**Q: I'm new to the admin side of the Claude API. Where do I see everyone who belongs to my organization, and how would I look up just one person?**

Organization members appear under the `users` path of the Claude API's Organization endpoints. Two `GET` calls cover what you want:

```
GET /v1/organizations/users
GET /v1/organizations/users/{user_id}
```

The first, named List Users, lists the organization's members. The second, named Get User, retrieves one member of the organization by user ID, which takes the place of `{user_id}` in the path. Members of a particular workspace are listed by a different endpoint, `GET /v1/organizations/workspaces/{workspace_id}/members`.